Three request habits do not carry over to Claude Fable 5 and Claude Mythos 5. Prefilling the assistant turn gets a 400 error. Setting a manual extended thinking budget also gets a 400 error. Turning thinking off with `thinking: {"type": "disabled"}` is unsupported too. When these models launched on June 9, 2026, they offered exactly one thinking mode, which is always on: adaptive thinking.